A sailing-guide publisher has hundreds of separate harbor write-ups to check against one style guide and then summarize in a single report. Together they are far more text than one Claude context window holds.

Work that fans out across genuinely independent files, documents or cases, especially more than one context window of it, fits the orchestrator strategy. The frontier model runs the loop: it plans, dispatches the pieces and synthesizes the results, while delegating the bulk work. Frontier cost scales with how hard the pieces are to coordinate. The publisher can build this with multiagent orchestration in Claude Managed Agents, configuring an orchestrator agent and the subagents it can call, each with its own model.

There is a limit. For one dependent chain, or work fitting a single context without a long cost tail, the orchestrator's model alone at lower effort won every case measured on earlier models.